A marketing team plans every campaign in Slack threads. Whenever Tomás wants Claude's help, he copies half a thread into another window, explains the background again, and pastes the answer back for his colleagues.

Claude Tag fits this way of working. It is a way for teams to work with Claude inside Slack, and it is in beta on the Team and Enterprise plans. Tomás tags @Claude in the channel to delegate a task, then turns to other work. Claude builds context from the channels it is in.

Tomás needs an admin step to happen first. A Primary Owner or Owner grants Claude access to selected channels and connects it to the tools, data and codebases they choose. After that, members tag @Claude in those channels to hand over tasks.